`sandbox.filesystem.allowRead` and `permissions.additionalDirectories` are Claude Code settings that a user can set to weaken `blockReadsOutsideWorkingDirectories`, the Claude Desktop key that limits reads outside a Code session's working directories. The first re-opens a path for shell commands. The second re-opens it for both Claude's file tools and shell commands. In their own settings, the user can re-open any path this way, up to their whole home folder. A settings file that is tracked in a git repository can't re-open a path. Separately, two Claude Code policy keys can weaken the block as well.